Two scripts feed a veterinary clinic group's monthly staff report. One reads with a key for the whole group, the other with a key for a single clinic. The developer merges the results, removes duplicate IDs, and still finds a receptionist's morning sign-in listed twice.

The Compliance API Activity Feed (`GET /v1/compliance/activities`) on Claude Platform explains the pair. It records sign-ins, sign-outs, and some setting changes once for the parent organization, here the group. It also records a copy for each linked organization, here a clinic, that the activity applies to. Every copy carries its own `id`, so matching on `id` never pairs it with the original. The copy's `organization_id` names the organization it was copied to.

The group report should count originals, read with the parent organization's key. A clinic's report should count that clinic's copies. Activities from before December 2026 have no copies.